**Checking whether a Claude Tag entry has no extra condition**

An empty string in Go, `Optional.empty()` in Java, `nil` in Ruby, and `None` in Python or Rust all mean the same thing on a Claude Tag domain entry: this allow or block rule has no additional condition on the request. The API value is `null`. Any other value is an expression in Common Expression Language (CEL). The field is `match.condition`, and code can only read it, because the beta Claude Tag API, available to Claude Enterprise organizations, offers no way to set it.